# The five effort levels in Claude Code

An effort level in Claude Code controls adaptive reasoning, in which the model decides whether and how much to think on each step. Every level is a trade between tokens spent and capability. The default fits most coding tasks, so changing it makes sense when you want a different balance.

At the bottom of the scale, `low` is meant for quick exchanges in which you check each result yourself. Brainstorming, a first sketch and a small edit such as a rename all belong here.

The role of `medium` depends on the model's default. On Opus and Sonnet models that default to it (Opus 5.5 and later, Sonnet 5.5 and later), it handles clearly scoped everyday engineering, such as implementing a new feature. On a model whose default is higher, it is the choice for cost-sensitive work that can give up some intelligence.

Choose `high` when verification matters or edge cases are likely. Fixing a bug in an existing codebase is a typical case. One step up, `xhigh` buys deeper reasoning with more tokens.

The top level, `max`, is for hard problems that you want Claude to work through without you, such as finding security vulnerabilities. It may show diminishing returns and it is prone to overthinking, so test it before adopting it broadly.

These names are relative. The scale is calibrated separately for each model, so `high` on one model does not stand for the same underlying value as `high` on another. Availability differs too: Fable models, Opus 4.7 and later, Sonnet 5 and later, and Haiku 5.5 offer all five levels, while Opus 4.6 and Sonnet 4.6 lack `xhigh`.